**MCP methods on the TypeScript `Query` object**

`mcpServerStatus()`, `reconnectMcpServer()`, `toggleMcpServer()`, `setMcpServers()`, `readMcpResource()` and `setMcpPermissionModeOverride()` manage Model Context Protocol (MCP) servers from `Query`, the object that `query()` returns in the TypeScript Agent SDK. The `mode` argument of `setMcpPermissionModeOverride()` is `'default'`, `'auto'` or `null`, and the call resolves to an object with an optional `warning` string.

```typescript
mcpServerStatus(): Promise<McpServerStatus[]>;
reconnectMcpServer(serverName: string): Promise<void>;
toggleMcpServer(serverName: string, enabled: boolean): Promise<void>;
setMcpServers(servers: Record<string, McpServerConfig>): Promise<McpSetServersResult>;
setMcpPermissionModeOverride(
  serverName: string,
  mode: 'default' | 'auto' | null
): Promise<{ warning?: string }>;
readMcpResource(serverName: string, uri: string): Promise<SDKControlMcpReadResourceResponse>;
```